**Can I group things under my own headings in the Claude sidebar?**

I want a "Garden plans" group containing two chats, a project, and an artifact. Do I have to stuff everything into one project?

**Answer:** No, sections do this. A section is a sidebar group under a heading of your own, and it can hold chats, artifacts, projects, and apps together. Sections are part of the new look in Claude, which is in beta on the web and Claude Desktop for Free, Pro, Max, and Ultra plans. There are two ways to put an item into one. You can drag it into the section, or click the three-dot menu "···" on the item and select "Move to section."